**Flashcards for new Claude Enterprise administrators using the Admin API**

Cover each answer and recall it first. Claude Enterprise means a claude.ai organization; Claude Console means a Claude Platform organization.

**Card 1. Name the user management resources and where they live.**
There are five beneath `https://api.anthropic.com/v1/organizations/`: `users` for members, `invites` for invitations, `rbac_groups` for groups, `rbac_groups/{rbac_group_id}/members` for a group's membership, and `rbac_roles` for custom roles.

**Card 2. Someone was invited and has not accepted. How do you cancel?**
Withdraw the invitation with `DELETE /v1/organizations/invites/{invite_id}`. Like creating it with `POST /v1/organizations/invites`, this takes an Enterprise Admin API key with the `write:members` scope. Checking status through `GET /v1/organizations/invites` or `GET /v1/organizations/invites/{invite_id}` takes `read:members`.

**Card 3. The person is already a member. Which call removes them, and which only signs them out?**
`DELETE /v1/organizations/users/{user_id}` takes them out of the organization. `POST /v1/organizations/users/{user_id}/sign_out`, a beta endpoint, signs them out everywhere while they stay a member. Holders of `owner`, `membership_admin` or `primary_owner` cannot be modified or removed through the API.

**Card 4. Finance asks for usage and cost figures. Which APIs supply them?**
A Claude Enterprise organization can choose between the Claude Enterprise Analytics API and the Usage and Cost Analytics API. For a Claude Console organization, the reports come through the second of these.

**Card 5. Who can call the Claude Academy enrollment endpoints?**
Claude Enterprise organizations can, unless they have HIPAA readiness enabled. Claude Console organizations cannot.